Every customer of a data-notebook startup gets a separate environment, set up at signup and retired on cancellation. The developer writing the provisioning role knows the HTTP calls but not the permissions behind them. Claude Platform on AWS controls access with AWS IAM, and each API route maps to an action under the `aws-external-anthropic` prefix. The environment lifecycle uses these five:

| Job | Route | Action |
| --- | --- | --- |
| Create | `POST /v1/environments` | `CreateEnvironment` |
| List | `GET /v1/environments` | `ListEnvironments` |
| Edit | `POST /v1/environments/{id}` | `UpdateEnvironment` |
| Archive | `POST /v1/environments/{id}/archive` | `ArchiveEnvironment` |
| Delete | `DELETE /v1/environments/{id}` | `DeleteEnvironment` |

Three of these routes are POST requests, yet each has its own action. If cancelled customers' environments should be archived rather than removed, the role needs `aws-external-anthropic:ArchiveEnvironment` and can go without `aws-external-anthropic:DeleteEnvironment`.